Crash simulations for an e-bike frame designer take most of a day, so a developer built one MCP tool that starts a job and another that the agent calls repeatedly to check on it.

MCP Tasks in Claude Managed Agents (beta, header `managed-agents-2026-04-01`) can replace that pair. An MCP Task is a call that may last beyond the usual time limit for an MCP tool, staying open for as long as 24 hours. The agent handles other work meanwhile, and the script gets the result when the task ends.

Three things are required:

- a session with async tools
- an MCP server that supports the MCP Tasks extension
- protocol version `2026-07-28` on that MCP server

The MCP server determines which calls become tasks, so that choice is made in the simulation server.